**Does the stand-in model see why the first model declined?**

The reasoning of a Claude model that refused a request doesn't carry over to a permitted fallback model, which answers without it. That holds for every permitted pairing, such as Claude Sonnet 5.6 falling back to `claude-sonnet-5`. Nothing breaks as a result, and nothing extra is charged for that content, because the Claude API discards any thinking blocks the receiving model is unable to read.